**Webhook events for external storage failure and recovery (Ruby SDK)**

Learning by webhook that external storage has failed or recovered relies on events that Ruby developers received on 2026-11-23. That release also put External Storage itself into the Admin API, as part of the beta, and gave Message Batches creation another error code. It was version 2.13.0 of the Anthropic Ruby SDK.